Two requests land on the same day for a tabletop-game rules helper built on the Claude API. The forum bot's owner wants complete rulings delivered sooner, and the live-chat owner wants words on screen sooner. Both ask for "less thinking".

Two different settings sit behind that phrase. Turning thinking off removes the thinking tokens, so it usually shortens the whole task, which is the forum bot's goal. It is the steepest capability trade and can cost a large share of quality. Turning off only up-front thinking targets time to first visible output, the live chat's goal. It helps only where replies would open with a long think, and it can cost quality too.

Some Claude models accept these settings at some effort levels and others reject them, so the developer confirms support for the model in use and tests each change on the eval.